**We cached token counts for our prompt templates months ago. Now we're pointing the app at a different Claude model. Can we keep the cached numbers?**

Recount them. Claude token counts are model-specific, so a count from the Claude API's `count_tokens` endpoint belongs to the model ID that was passed with it. The rule is to name the exact model that the later inference request will use. If your app will now run on `claude-opus-5-6`, count against that ID. In the Python SDK:

```python
from anthropic import Anthropic

client = Anthropic()
resp = client.messages.count_tokens(
    model="claude-opus-5-6",
    messages=[{"role": "user", "content": "Summarize the ticket below."}],
)
print(resp.input_tokens)
```

Storing the model ID beside each cached count makes it clear which numbers apply to which model.